**Confirming that a skill fired during an eval**

Besides scoring the answer, a `claude plugin eval` case can verify that a particular skill of your Claude Code plugin was invoked. One invocation during the run is enough to pass, whether Claude used the short name or the namespaced `plugin-name:skill-name`. The name to match is the skill's directory name under `skills/`, which goes in place of `your-skill-name`. This check is a grader of type `tool_used`, kept in a file like `graders/skill-fired.md`:

```markdown
---
type: tool_used
tool: Skill
input_match: '"skill"\s*:\s*"(?:[\w-]+:)?your-skill-name"'
---
```